The computer use tool on Claude Platform gives Claude screenshot, mouse, and keyboard control of a desktop environment that your application operates. Developers reach it through the Messages API, by sending `/v1/messages` requests that include the `computer` toolset or tool. Its status varies with the model: on the Claude API it is available for models such as Claude Opus 5.5 and in beta for models such as Claude Opus 4.7. Claude Managed Agents does not offer the computer use tool.